**My Claude Code hook on Windows fails with `PowerShell started no program`. The command is just a quoted string, so what is PowerShell complaining about?**

The hook ran in PowerShell, and PowerShell doesn't execute a `command` made only of quoted strings. It prints the string. A setting like this prints the path and never starts the program:

```json
"command": "\"C:\\Tools\\guard.exe\""
```

The fix depends on what you intended. If the hook is supposed to print text, such as a JSON object for Claude Code to read, add `"shell": "powershell"` to the hook. It then prints the text and exits 0. If you meant to launch a program or script, you have to change the command itself, for example by putting PowerShell's `&` operator before the path of a `.ps1` file.